Tomasz, a systems administrator at a university lab, has just pushed a shared server connection to twenty researchers' computers, where people sign in to Claude Desktop with a Claude account. Before he announces it, he wants proof that it arrived.

Claude Desktop shows the effect of SSH settings keys from Claude Code's managed settings, such as `sshConfigs`, in its environment selector. Tomasz goes to a computer that he deployed the keys to, restarts Desktop, opens the **Code** tab, and opens the environment selector there.

The name of a deployed SSH connection appears under **SSH** or **Other machines**. When the name isn't visible right away, it may sit one row deeper, so he opens the **SSH**, **More**, or `Show <count> more` row before deciding that the deployment failed.